**Learning whether a task resumed after a usage limit**

After a claude.ai usage limit pauses a task, Claude Code v2.1.234 or later reports the outcome through `Notification` hooks. If the computer was asleep longer than roughly 30 minutes when the limit reset, nothing continues until you press `Enter`, and the type is `quota_auto_resume_stale`. After a shorter sleep, or none, work picks up at the reset. It can pick up earlier if you add usage credits, upgrade your plan, or switch models in Claude Code during the wait, with a model-setting exception. A continuation is reported as `quota_auto_resume_fired`.